# What can be staged early and what can't be undone: self-hosted Claude Managed Agents

An upgrade of self-hosted Claude Managed Agents to 0.20.0 has a preparation phase and a switch. The switch is the disruptive part. The server is unavailable while releases change over, so operators schedule a maintenance window for it. Extracting the new release and giving it a copy of the settings both happen before that window opens.

On Kubernetes, preparation starts with unpacking the new `.tar.gz` archive. The operator builds and pushes images from it, using the archive's release number as the tag, then copies `cma-server-values.yaml` and each sandbox values file, such as `cma-values.yaml`, into the archive's top directory.

The changes that a particular starting release requires also belong to preparation unless an item says otherwise. They go only into the new release's files, because the old release doesn't start when it finds a setting that it doesn't support. Server settings sit under `server.config` in the Kubernetes server values file, or in `compose.config.yaml` on Docker Compose. Chart values, which apply to Kubernetes, go outside `server.config`.

The upgrade also includes a migration, meaning a change to the database schema, and the migration can't be reversed. Rolling back might require restoring a backup, which loses everything written since that backup was taken. The old archive, images and settings are kept for a rollback. The old sandbox image has a second reason to stay in the registry on Kubernetes: some existing sessions continue to use it.

Patch releases, where only the third number of the version changes, are the exception. They carry no migration, so the backup and the release-specific "From" changes can be skipped, and Kubernetes servers can stay running.